**Reaching claude.ai and Cowork users with automatic plugin updates**

For a Claude Code plugin to be something people add on claude.ai or in Cowork, with new versions reaching them automatically once each pushed version is published, the author submits it to Anthropic's directory. Users who add it there also find it loaded in their Claude Code sessions, which happens through account sync. Two prerequisites apply to the author: the plugin must be in a GitHub repository, and the submission must come from a paid claude.ai plan.